A `permissions` block in a Claude Code `settings.json` can combine all three rule arrays with a starting mode:

```json
{
  "permissions": {
    "allow": ["Bash(npm run *)"],
    "ask": ["Bash(git push *)"],
    "deny": ["Read(./.env)"],
    "defaultMode": "acceptEdits"
  }
}
```

The `allow` entry approves `npm run` commands without asking. The `ask` entry makes Claude Code prompt before `git push`. The `deny` entry blocks reads of `.env`, and `defaultMode` starts sessions in the `acceptEdits` permission mode.